**How does my Claude Code hook script find out what's going on when it runs? Is there an argument I parse?**

For a command hook, read stdin. Claude Code sends every hook event a set of common input fields as JSON, together with fields specific to that event. A command hook (a shell command that runs at a lifecycle point) gets the JSON on stdin, while an HTTP hook gets it as the POST request body.

Three of the common fields cover the basics. `session_id` identifies the current session, `cwd` is the current working directory at the moment the hook is invoked, and `hook_event_name` names the event that fired. A trimmed payload looks like this:

```json
{
  "session_id": "abc123",
  "cwd": "/home/user/my-project",
  "hook_event_name": "PreToolUse"
}
```